# How to edit a saved Claude Code workflow

A saved dynamic workflow is a JavaScript file, for example in `.claude/workflows/`, that orchestrates subagents and runs as the command `/<name>`. Follow these steps to change one.

1. **Load the reference.** Run the `/workflow-authoring` bundled skill before touching anything. It loads the script-writing reference that Claude works from, and it requires Claude Code v2.1.248 or later.

2. **Make the change.** Edit the `.js` file yourself or ask Claude to do it.

3. **Keep `meta` literal.** `export const meta` stays the first statement, as a plain object literal with a `name` and a `description`:

   ```javascript
   export const meta = {
     name: 'audit-routes',
     description: 'Audit every route handler for missing auth checks',
   }
   ```

   A variable, function call, spread, or any other non-literal value inside it causes Claude Code to remove `/<name>` from `/` autocomplete.

4. **Use the body's helpers.** In addition to `agent()`, `pipeline()`, and `parallel()`, the body can call `phase()` to group the agents that follow under a title in the progress view. It can call `log()` to show a message above the phases, and it can read the `args` global, which carries input supplied at invocation.

5. **Match phase titles.** If `meta` lists `phases`, every entry needs exactly the title you pass to `phase()`. A `phase()` title without a matching entry gets its own progress group.

6. **Reload and run.** To use the edited version in the current session, run `/reload-skills`, which re-reads the workflow directories, and then run `/<name>` again. Claude Code reports a syntax error in the body when you run the workflow.